`event.sequence` is a 0-based counter attached to Claude Code's OpenTelemetry events to help order them. It is counted per Claude Code process, not per session. The value begins at 0 whenever a process starts and increases for as long as that process lives. Running `/clear` does not reset it: the command assigns a new `session.id`, but the counter continues from where it was.